The `BetaSpendLimitIncreaseRequest` object, which the Claude API's beta Deny Spend Limit Increase Request endpoint returns, has two fields with fixed sets of string values. `status` takes `"approved"`, `"denied"` or `"pending"`, and its type is `BetaSpendLimitIncreaseRequestStatus`. `period` takes `"daily"`, `"monthly"` or `"weekly"`, and its type is `BetaSpendLimitPeriod`.